After finishing setup, an in-house attorney at a hotel group noticed that he had described his team's escalation rule incorrectly. He doesn't write code and expected to need an engineer to dig through settings.

With the Commercial Counsel plugin in Anthropic's claude-for-legal repository, he can make the fix himself. The plugin's cold-start interview, the first-run conversation about how the team works, writes what it learns to this file:

```
~/.claude/plugins/config/claude-for-legal/commercial-legal/CLAUDE.md
```

That file is a plain-English document about the team, and the user edits the document itself, with no config file involved. Every other skill in the plugin reads it before doing anything, which makes it the right place for the correction. He opens the file, rewrites the passage on escalation in ordinary sentences, and the skills read the corrected text when they next run.